A bowling-league app's developer has booked a single afternoon to switch its match-recap writer over to machine-issued credentials for calling Claude, and wants to line up access beforehand rather than stall waiting on a colleague.

Workload Identity Federation (WIF) with SPIFFE, the workload identity standard, has prerequisites on two sides.

In the Claude Console, the person doing the setup needs permission within the Anthropic organization to create three kinds of object: service accounts, federation issuers and federation rules. Familiarity with those WIF concepts is expected too.

On the infrastructure side, a SPIFFE deployment such as SPIRE has to be issuing workload identities already, with a registration entry for the recap writer. It also has to make JWT-SVIDs, the signed tokens that carry a workload's identity, available to that workload, since WIF for the Claude API does not accept X.509-SVIDs.